**`client.messages.create` with a custom Skill (Python)**

`client.messages.create` in the Anthropic Python SDK uses an uploaded Skill when `container` lists the Skill and `tools` enables code execution, which the Claude API requires for Skills. This request to `claude-opus-5` generates a daily status report. Here `client` is `anthropic.Anthropic()`, `skill` came from `client.skills.create`, and `activity_log` is a string.

```python
response = client.messages.create(
    model="claude-opus-5",
    max_tokens=4096,
    container={
        "skills": [
            {"type": "custom", "skill_id": skill.id, "version": "latest"}
        ]
    },
    tools=[{"type": "code_execution_20250825", "name": "code_execution"}],
    messages=[
        {
            "role": "user",
            "content": f"Generate the daily status report from this activity log:\n\n{activity_log}",
        }
    ],
)
```